Suppose an application stores thinking blocks and replays them through the Claude API. If Claude Opus 5.6 or Claude Sonnet 5.6 generated them, sending them to an earlier model won't carry the thinking over, and sending them from an account that is neither the originating one nor linked to it won't work. Rewriting earlier turns is policed too, and no account is exempt: both models apply what is called the history-editing check to all accounts.